Index suggestions, schema recommendations and analysis of slow queries come from the Atlas Performance Advisor, and a Claude user can obtain them through a marketplace plugin. That plugin is MongoDB Atlas, which counts performance optimization among its key features and names the Performance Advisor as the origin of this advice. Among the tools it lists is `atlas-get-performance-advisor`, whose name refers to the Advisor.